"The Fundamental Truth" is a three-part claim in the Optimization Function Selection skill of the bio-research plugin in Anthropic's knowledge-work-plugins repository. It holds that the default state of every new discovery is irrelevance, the default state of every new technology is non-use, and the default state of every company is death. The skill says that scientists must actively work against these defaults by choosing the right metrics and scoring well on at least one evaluation axis.